An HTTP 403 response to a request that re-enables a Claude API key can carry an endpoint-specific code. For Enable API Key (`POST /v1/organizations/api_keys/{api_key_id}/enable`), two such codes share the 403 status, so a caller tells them apart by reading `error.details.error_code` from the body. One is `sandbox_egress_restricted`, and the other is `api_key_requester_unconfirmed`.